**Did the Claude API drop most of my prompt? Usage says 50.**

*I sent roughly a hundred thousand tokens of context with prompt caching on, and `input_tokens` came back as 50. That looks like truncation to me.*

That number alone doesn't indicate truncation. A tiny `input_tokens` value is normal when prompt caching works well, because the field counts only tokens after the last cache breakpoint. Check the two cache fields next to it. A request with a full cache hit can report:

```text
cache_read_input_tokens: 100,000
cache_creation_input_tokens: 0
input_tokens: 50
```

Here 100,000 tokens came from the cache, nothing new was written, and 50 tokens were the user message after the breakpoint. The request processed 100,050 input tokens in total.